Raw Recording in the Zoom Meeting SDK, the method of capturing raw meeting data under local recording permission, turns off local `.mp4` recording for the SDK user. The host is still able to record to the cloud. Raw Streaming, the alternative that runs under live streaming permission, changes what other participants are shown: they see a "live streaming" notification in place of a "recording" one. The Zoom plugin's Windows raw video capture guide lists these as key differences.